Flexible Grouping, one of the closing sections of the math teacher plan in the `k12-lesson-differentiation` skill (anthropics/k12-teacher-skills), has three parts. It gives one bullet per tier, at most 15 words each, stating the placement signal for that tier. One sentence then states the evidence basis, such as "Default profile applied — no diagnostic data available". It ends with the note "Groups are revisable — revisit after the formative check."